**Does Anthropic's financial-services repo have a quick command for previewing a company's upcoming earnings, and what do I pass to it?**

Yes. The equity-research vertical plugin in Claude for Financial Services, Anthropic's GitHub repository `anthropics/financial-services`, includes a slash command called `earnings-preview`. A vertical plugin there is a bundle of skills, slash commands and data connectors for one area of financial services. The command's file opens with this front matter:

```
---
description: Build a pre-earnings preview with scenarios
argument-hint: "[company ticker]"
---
```

So the argument it expects is a company ticker, shown by the hint `[company ticker]`. Like the rest of the repository, it drafts analyst work product for review by a qualified professional and is not investment advice.